**Blocking personal accounts in Claude Desktop without MDM**

An Enterprise plan owner can have Claude Desktop (4.29.0 or later) refuse personal accounts and non-allowed organizations on computers where a member has signed in to the owner's organization. Blocking begins at the next launch after that sign-in. It lapses after 30 days in which no member uses the organization on that computer, and any person using the machine is able to remove it. The beta switch is in Organization settings > Organization and access, under "Security," and is called "Limit Claude Desktop to allowed organizations (shadow IT)."